**Reading a plugin's shares with Go**

The shares belonging to an organization plugin can be read at GET /v1/organizations/plugins/{plugin_id}/shares, and they come back as a page of `anthropic.BetaPluginShare` items. Listing is the single operation on this resource in Anthropic's Go SDK, so it has no method to create, update or remove a share. A Go program supplies the plugin ID and a params value to the beta call `client.Beta.Organization.Plugins.Shares.List`.

```go
client.Beta.Organization.Plugins.Shares.List(
    ctx context.Context,
    pluginID string,
    params anthropic.BetaOrganizationPluginShareListParams,
) (*pagination.PageCursor[anthropic.BetaPluginShare], error)
```